Claude Dashboards takes a question written in plain language and turns it into a dashboard that Claude builds. The dashboard is not a one-time snapshot: as the underlying data changes, Claude keeps it current. Anthropic described this behavior when it announced the beta in the Claude changelog on October 8, 2026.